**Filling in a config allowlist: which model IDs and header do I need for compaction with preserved thinking, and does Bedrock have it as GA?**

It's beta everywhere, Amazon Bedrock included, under the header `compact-2026-09-04`. The supported models are:

```
claude-fable-5-2
claude-fable-5-1
claude-mythos-5-2
claude-mythos-5-1
claude-opus-5-6
claude-opus-5-5
claude-sonnet-5-6
claude-sonnet-5-5
claude-haiku-5-5
```

Besides Amazon Bedrock, the beta is offered on the Claude API, Claude Platform on AWS, Claude Models on Google Cloud (Google managed) and Microsoft Foundry. The feature lets thinking blocks in turns kept after an API-written summary stay valid, provided each compaction runs on a model with preserved thinking, kept turns follow directly and unchanged, and `system` and `tools` stay the same.